Marta is setting up a Python notebook to experiment with search over her team's code, and her first draft pastes the Claude API key directly into the cell that creates the client. She wants a shorter setup that reads the key from her shell environment instead.

The Anthropic Python SDK already does this. The Claude Cookbook's Contextual Retrieval guide, published September 13, 2024, builds its client like so:

```python
import os
import anthropic

client = anthropic.Anthropic(
    # This is the default and can be omitted
    api_key=os.getenv("ANTHROPIC_API_KEY"),
)
```

The comment is the useful part. Reading the key from the `ANTHROPIC_API_KEY` environment variable is the default behavior, so the `api_key` argument is optional. Once Marta has set that variable, she can drop the argument and write `client = anthropic.Anthropic()`. In the guide, this client is later used to generate contextual descriptions for chunks.